**Launch checklist: one EFS user profile for the entire application**

Use this list on Claude Platform when you answer No to the Enterprise Frontier Safeguards (EFS) question about your end users and you hold the key and bucket. The work consists of two steps and a verification, with organization setup ahead of them.

**Prerequisite**
- [ ] The organization is set up. If it isn't, do that first, and use the Claude Console for the workspace step.

**Step 1: an approved user profile**

If the application has no user profile approved for the whole application, follow the one line that matches your case.
- [ ] The Console asked about end users: answer **No** with EFS selected. That answer creates or selects the user profile, which is marked as non-promptable. Copy the ID from the **User profiles** page and wait for Anthropic's approval.
- [ ] The Console never asked, or EFS was turned on with the Admin API: create an `application` user profile and request EFS approval for it.

**Step 2: the ID on every request**
- [ ] Each request sets the `anthropic-user-profile-id` header to the profile's ID.
- [ ] Each request goes through the workspace with EFS on.

**Verification**
- [ ] The approval has come through.
- [ ] Test requests have been sent, and real traffic has not started.
- [ ] New objects have appeared in your bucket.

Open the application to real traffic after the last box is checked.